**Operating a library catalog that has no API**

A public library's catalog software can only be worked by mouse and keyboard, so a developer built an agent in which Claude operates it to update records. The agent uses an older version of the computer use tool and its beta header. Pointed at Claude Sonnet 5.6, it gets a 400 error.

Claude Sonnet 5.6 supports computer use through the `computer_toolset_20260801` toolset and refuses every earlier tool version. The migration goes like this:

1. Put the toolset in place of the old tool, and remove that tool's beta header.
2. Update the request and the agent loop, because the toolset lets Claude send several actions in one turn.
3. Remove any `fine-grained-tool-streaming-2025-05-14` beta header, which returns a 400 error with the toolset. Set `eager_input_streaming: true` on user-defined tools that need it instead.